# Questions and answers: success signals that mislead in Claude Desktop on 3P

Claude Desktop on third-party (3P) with an LLM gateway can pass one step and fail the next. These three cases are examples.

**The browser says "Connected". Why does the app say that sign-in failed?**
Usually the identity provider's application is registered as a confidential (Web) client and is waiting for a client secret. Claude Desktop never sends one, because it is a public PKCE (Proof Key for Code Exchange) client. The same mismatch produces `Token exchange failed (HTTP 401)`.

**Sign-in completed. Why does the gateway refuse requests?**
Look at the token that reaches the gateway and check it against the audience, issuer and keys that the gateway validates. If the gateway is LiteLLM, also confirm that the person has a LiteLLM user record, because LiteLLM rejects users without one.

**The connection test passed. Can the gateway's intermediate certificate still be missing?**
Yes. The app can fetch an intermediate certificate for itself, and Claude Code can't, so Claude tab sessions can still fail with `SSL certificate verification failed (UNABLE_TO_VERIFY_LEAF_SIGNATURE)`. To see what the gateway really sends, run this from a machine with a direct connection to it, substituting your gateway's host name:

```bash
openssl s_client -connect llm-gateway.example.corp:443 -servername llm-gateway.example.corp -showcerts </dev/null
```

When the intermediate certificate that issued the gateway's certificate isn't in the output, set the gateway or its load balancer to send the full chain.